`inference_data_privacy` is a read-only attribute of the `anthropic_beta_workspace` data source in the Anthropic Terraform provider. It describes where the Workspace's retained inference data and transcript copies go, and whether Anthropic's human review applies. Terraform reads the attribute only if `efs-2026-10-01` is put in `betas`:

```hcl
betas = ["efs-2026-10-01"]
```